**Q: I assume I have to sort and rename my audit files, then feed them to Claude one at a time. With over 100 documents, is that even worth doing?**

You can skip both of those steps. In the Claude desktop app, Claude Cowork can process an entire folder of audit documents at once, including policies, procedures, contracts, evidence, and scans. Claude reads each file to understand what it is, so you don't need to rename or sort anything beforehand. A file named "scan0042.pdf" can go in exactly as it is, alongside everything else in the folder. What you do supply is the audit framework and scope in your prompt, which Claude uses to categorize the documents it has read.